Specificity settles which rate a Claude apps gateway charges when more than one contracted-rate row fits a request. The exact string that the gateway sent upstream ranks highest. Lacking a row for that, the spend meter takes one matching precisely the ID the client requested, and a row naming the built-in model, such as `claude-sonnet-4-6`, comes last. This ranking compares the `model` field of the rows under `pricing.overrides` in `gateway.yaml`.